**Installing a skill together with its connector**

Consider a custom skill that teaches Claude how your team uses its issue tracker. The skill cannot reach the tracker itself, so it relies on a connector, and you want people to install both in one go. The same need comes up when multiple skills should be installed as a set. In either case the answer is to build a plugin containing them. If you then submit that plugin to the directory, it goes through a check by Anthropic before it appears there.